Retiring the `inference-worker` service account on Claude Platform fails with `400` as long as a live Workload Identity Federation (WIF) rule still points at it, and an issuer in use by a live rule behaves the same way. Once the referencing rule is retired, the call can go through. Running it again on an already retired resource also succeeds. This repeatable soft delete, available for service accounts, issuers and rules, is called archiving. In the Anthropic Python SDK:

```python
client = anthropic.Anthropic()

client.organization.federation.rules.archive("fdrl_01ABCDEFabcdef0123456789XY")
client.organization.service_accounts.archive("svac_01ABCDEFabcdef0123456789XY")
```